The capability zone is the part of an AI model's knowledge where the model is well-stocked. Claude Academy's AI Capabilities and Limitations course defines it by three traits of the training data: the topic appeared frequently, it appeared recently, and it appeared consistently. "Recently" is measured within the training period, so it does not include anything after the knowledge cutoff, the date at which the model's knowledge is frozen.